Anthropic's Code Modernization Playbook, in its chapter "The ROI of code modernization," argues that the costs and returns of modernizing legacy code follow different timelines. The costs are often front-loaded and visible. The returns show up across several dimensions and compound over time. The playbook names four of them: increased speed and scale of development, risk reduction, improved knowledge preservation and financial gains. ROI here stands for return on investment.